After an agent moves to Claude Sonnet 5.6, its logs may hold `thinking` blocks with no text at the points where Claude commented between tool calls. Those blank blocks stand in for progress updates longer than a sentence or two, which Claude Sonnet 5.6 hides unless told otherwise. To read them through the Claude API, the developer sets the display value so that longer progress updates are shown.